**Same connection ID, different access token: what happened in the code exchange**

A code exchange that hands back an unchanged connection ID along with a new access token is working as intended. In Claude Platform's Linked billing beta, this is the outcome for a customer who was already linked and then approved an identical, single-scope request. Leave the stored connection ID as it is and store the newly issued access token. The case applies when both the existing connection and the latest approval use the `billing:attribution` scope and nothing else.